Zero Trust, as defined in Anthropic's "Zero Trust for AI agents" article (May 27, 2026), means "trust nothing, verify everything, and assume breach has already occurred." Anthropic calls it a proven foundation for security leaders but says its principles need new shape for agentic systems. The article names four changes: identities that are cryptographically rooted, permissions scoped per task, memory protected against poisoning, and defensive operations that run at the speed of autonomous attackers.